The environment set on a Claude Tag channel rule affects new sessions only, in Slack channels whose names match the rule's pattern. A session that was running before the change stays on the environment where it began. Renaming works the same way going forward: once a channel has a new name, the sessions started afterward follow whichever rules match that new name. To try out a freshly chosen self-hosted environment, start a new thread in a matching channel.